**`McpStdioServerConfig` (TypeScript Agent SDK)**

`McpStdioServerConfig` configures a stdio MCP server in the TypeScript Agent SDK and is one of the four members of the `McpServerConfig` union. The string `command` is its single required field. Even `type: "stdio"` can be left out, as can `args`, `env`, `timeout` and `alwaysLoad`.

```typescript
type McpStdioServerConfig = {
  type?: "stdio";
  command: string;
  args?: string[];
  env?: Record<string, string>;
  timeout?: number;
  alwaysLoad?: boolean;
};
```